Every Friday, an office manager builds a spreadsheet to work out how much of each team's shared Claude money is left for the month.

On a Claude Enterprise plan with pooled group budgets (beta), where a group's members draw from one shared monthly amount, that view already exists. He can open Organization settings > Usage, select the "By group/tier" tab, and read the Pooled budget column at any time. The column shows each group's pooled budget and how much of it has been used this month.

Color marks the groups that need attention: the bar turns amber at 75% and red at 90%. If the Sales row shows a red bar, at least 90% of its pool is spent. If the Facilities row shows a dash, that group has no pooled budget.